Farid leads a platform team that uses two Claude Code plugins built on the same shared helper. One plugin insists on an old line of the helper and the other on a new one. He tries several helper versions in turn, and none pleases both.

Claude Code reports this with a dependency error of the form:

```text
<Plugin or Dependency> "<name>" has conflicting version requirements
```

It means no version satisfies every range that pins the named plugin, so trying further versions can't help. The message lists the ranges, which shows Farid where the requirements fail to overlap.

One of the requirements has to change or go away. He can uninstall one of the conflicting plugins, update one of them, or ask the upstream author to widen its constraint. Farid updates the older plugin first, and if that doesn't clear the conflict, he'll write to its author.